Two values have to reach a developer's machine before Claude Code can use the organization's LLM gateway: the gateway's base URL and a credential. There are two ways to get them there. Developers can set the variables on their own, which is the route for organizations that lack settings distribution. Where distribution does exist, the admin delivers the values centrally, using the organization's secrets tooling and a managed settings file.